Where should prompt-writing effort go for a lengthy, unattended job? Detailed procedures for each step are mostly unnecessary, particularly once the objective is clear. The more useful addition on a complex asynchronous workload concerns stopping: the model should be nudged to keep going until nothing remains to do. This advice describes Claude Fable 5.1, which runs very long tasks with little methodological guidance but sometimes ends a turn before the work is finished.